One change in a post-closing tracker can alter another status. When the last tier 1 consent (a Required Consent named in the purchase agreement schedule) is obtained, the purchase agreement obligation should be flagged as met. For this reason, Claude is told to do more than edit the entry the attorney mentions: it also recalculates downstream status and then displays the changes. This procedure is the manual update in Mode 4 (`--update`) of the integration-management skill, which ships in Anthropic's corporate-legal plugin in the claude-for-legal repository.